`ttlMs` is a required number in `ListToolsResult`, the result of `tools/list` in the Model Context Protocol (MCP) 2026-07-28 schema. It is a hint from the server about how long the client MAY cache the response before fetching it again. The unit is milliseconds, so `"ttlMs": 3600000` stands for one hour. Its semantics are analogous to max-age in the HTTP `Cache-Control` header.